**Q: When an asynchronous MCP task finishes, do I need a special parser for its output, or does it look like a normal response?**

It looks like the normal response. In the Model Context Protocol Tasks Extension proposal SEP-2663 (created 2026-04-27, status Final), a finished task is a `CompletedTask`, written in TypeScript as:

```ts
export interface CompletedTask extends Task {
  status: "completed";
  result: JSONObject;
}
```

Although `result` is typed as a generic `JSONObject`, its structure matches the result type of the request that created the task. A task created from a `CallToolRequest` (the `tools/call` method) returns a `CallToolResult` structure there, so code that already handles `CallToolResult` can be applied to `result`. SEP-2663 records the accepted design; authoritative requirements live in the current MCP specification.